Claude Platform workspaces, which separate projects, environments or teams within an organization, come with five recommended practices:

1. Plan the structure before creating workspaces, considering billing, access control and usage tracking.
2. Choose names that indicate purpose, such as "Production - Customer Chatbot" or "Dev - Internal Tools".
3. Configure spend and rate limits to prevent unexpected costs and ensure fair resource distribution.
4. Review membership periodically so that only appropriate users have access.
5. Monitor workspace-level consumption with the Usage and Cost Analytics API.